Lost detail, added latency and more text for the main agent to read are costs that persist when a subagent is called as a tool rather than through a handoff. Detail is lost because what comes back is still a summary. Latency grows because every call runs a model loop nested inside the main one. The reading load rises because the structured result usually exceeds the old summary in size, and the main agent takes in the whole of it. Anthropic's single-agent-loop-kit names these under "What this does not fix" in step 4 of its skill.